A stock-footage library has 150,000 clip transcripts that need search keywords. Its developer wrote a loop that sends one Claude API request, waits for the answer and sends the next, each time with the same long tagging guide. Nobody needs the keywords right away.

The Batch API fits this job. It processes large volumes of requests asynchronously and takes 50 percent off both input and output tokens. Claude Sonnet 4.6, for example, drops from $3 input and $15 output per million tokens to $1.50 and $7.50.

The repeated tagging guide is a candidate for prompt caching, which stores prompt content (a cache write) for cheaper reuse (a cache read). Cache multipliers stack with the Batch API discount, so the library can use both at once. The read multiplier varies by model, from 0.025x to 0.1x base input. Fast mode isn't available with the Batch API.